`[CLI_NOT_RUNNABLE]`, shown as `Claude Code didn't run on <host>`, is an install error in Claude Desktop SSH remote sessions. One cause is a glibc older than 2.17 on the remote host, which this command checks when run there:

```bash
ldd --version
```

A separate install error, `Unsupported remote platform`, means that the session has to use a host with a supported operating system and processor.